Setting `url_sources` as shown below narrows where Claude's web fetch tool may take URLs from in a Messages API request. Normally, URLs in client-side tool results (output from tools your own application runs) are among those Claude can fetch. With `client_tool_results` set to the type `none`, a URL that appears only in such a result is no longer fetchable.

```json
{
  "type": "web_fetch_20250910",
  "name": "web_fetch",
  "url_sources": {
    "client_tool_results": { "type": "none" }
  }
}
```